A gardening-advice chatbot is being tuned with Claude's hillclimb workflow, which tests variants round by round and produces `report.html` through a report builder. Its developer wants an extra page of per-question scores for the nursery owner and wonders which numbers to start from.

The builder writes per-case scores to `trajectory/scores.tsv`, and a hand-built results page takes them from there. Where no `node` or `bun` is available to run the builder, the script computes them the same way from `results.jsonl`.

Means follow the builder's two stages. Each case is first averaged over its status-ok reps (repeat runs), and those case averages are then averaged across cases. Suppose one case has three ok reps scoring 1, 1, 1 and another has a single ok rep scoring 0. The case averages are 1 and 0, so the mean is 0.5. Calculating this way keeps the page in agreement with `report.html`.